**Custom instructions** are a Claude Tag admin setting that holds standing guidance for Claude. Claude reads that guidance in every session on the scope where it is set, a scope being a Slack channel, a workspace, or the whole organization. Admins manage them at `claude.ai/admin-settings/claude-tag`, where most controls need the Owner role or, on the Enterprise plan, the **Claude Tag Admin** permission.